An audit senior looks over a randomly drawn set of journal entries and notices that it missed a very large entry posted on the last day of the quarter. She wants to include it without discarding the random draw.

The sox-testing skill in Anthropic's Finance & Accounting plugin (repository anthropics/knowledge-work-plugins) provides targeted selection for this case. Targeted selection is a supplement to random selection for risk-based testing, so the random items stay. It picks items with specific risk characteristics: high dollar, unusual or period-end. The rationale for targeted selections must be documented.

Her entry is both high dollar and period-end, so she adds it and writes down those reasons. The skill's sample table has a Selection Basis column that shows how each item was chosen:

```
| Sample # | Transaction Date | Reference/ID | Amount | Selection Basis |
```